PitchBook Premium, the Claude marketplace listing for PitchBook's private capital market intelligence, includes these company-related tools:

```
pitchbook_get_company_deals
pitchbook_get_company_investors
pitchbook_get_company_financials
pitchbook_get_team_members
pitchbook_get_employee_counts
pitchbook_get_similar_companies
pitchbook_get_public_equity_data
```

Three of the seven names begin with `pitchbook_get_company_` and refer to deals, investors and financials. The other four refer to team members, employee counts, similar companies and public equity data.